**Our directory sync has logged harmless failures for months whenever it tries to change an admin's role in Claude Console. Safe to keep ignoring them?**

No, look at those requests now. On January 7, 2027, the Admin API became able to manage admins in most Claude Console organizations. Requests to remove an admin or change an admin's role used to fail, and they can now succeed.

If the sync relied on those failures without anyone intending it, the next run could actually change a role or remove an admin. Any script that syncs members from another system carries this risk. Check what yours sends for your admins, covering both removals and role changes.